A nightly job at a newsletter company captures a command's standard output in a variable and logs it when a request fails. After an upgrade of Anthropic's `ant` CLI, the command-line tool for the Claude API, the logged reason is blank.

The destination of the error message depends on the version. When an `ant` request fails, the method, URL and status go to stderr. From `ant` 2.17.0 onward the error message goes to stderr too, while before 2.17.0 it went to stdout. A capture of stdout alone therefore stops seeing it after the upgrade.

Redirecting stderr brings the message back, as in this lookup of a Claude Managed Agents (beta) agent:

```sh
OUT=$(ant beta:agents retrieve --agent-id bogus --transform-error error.message -r 2>&1)
```

With `2>&1`, the variable also receives the method, URL and status. `--transform-error error.message -r` reduces the error body to its message.